**Q: Claude Platform on AWS has "Claude Platform" in its name, so I figured the usual non-promptable user profile rules carry over and I can start creating profiles today. Right?**

Hold off on creating them. For this purpose, Claude Platform on AWS is treated as a cloud platform. If you plan to offer Enterprise Frontier Safeguards (EFS) to your own customers (end customers) through a non-promptable offering on any cloud platform, your account team is the first stop: ask them which EFS requirements apply to you.

The order matters. That conversation belongs before you create any user profiles, so don't set up profiles first and ask for confirmation afterward.